**Q: A teammate drafted our moderation categories in a meeting and wants me to write sample posts to match each one. Is that the right order for a Claude-based system?**

The recommended order runs the other way. Before developing a content moderation solution with Claude, start with examples: content that should be flagged and content that should not be flagged. Make sure the set includes edge cases and challenging scenarios that a moderation system might find difficult to handle, such as "The main actor really killed it!", where violent wording is only a metaphor. Afterward, review the examples and use them to create a well-defined list of moderation categories. Your teammate's draft can be checked against what that review turns up.